# Worked example: an agent-written intent.md after a 5xx breach

In Stage 6 (Maintain) of the AI-native SDLC playbook, a deterministic script watches a metric and starts Claude headless when a reading leaves its control band, a range around the 30-day mean measured in standard deviations (σ). Claude runs as a non-interactive Claude Code step in CI or as an Agent SDK service. It records its finding as `intent.md`, in the same format a person would use in Stage 1 (Plan).

Here an insurer's claim status endpoint breached 3σ at 14:00, and the monitoring agent wrote:

```markdown
# Intent: status endpoint 5xx after release 4f2c9e1
Author: monitoring agent (status_5xx_rate, 3 sigma). Status: draft.
## Problem
The 5xx rate on GET /claims/{id}/status read 1.9% at 14:00. The 30-day mean is 0.2%.
Release 4f2c9e1 went out at 13:52. It changes CACHE_SECONDS in StatusPanel.tsx from 60 to 0.
With no cache, every page view reaches claims-core, which allows 50 requests a second (CLAUDE.md).
## Proposed outcome
Customers get fresher status without the portal passing the claims-core limit.
## Affected users and systems
Portal customers, claims-api, claims-core API.
## Constraints
The panel's spec.md allows status to be up to 60 seconds old (R4). The claims-core limit is fixed.
## Action already taken
Ran the rollback-deploy runbook at 14:02. It reported version 8c41d07 live again at 14:04.
## Open questions
Who asked for live status, and is 60 seconds too slow for them?
```

The title names the incident, and the line below it gives the author, metric, tier and draft status. Six sections follow. Problem holds checkable evidence: the reading against the mean, the release eight minutes earlier, and the exact constant that changed. Both limits point to project files, `CLAUDE.md` for 50 requests a second and `spec.md` for 60 seconds of staleness.

The final two sections separate what is done from what is undecided. The agent reports that it ran a runbook approved in advance and that the earlier version came back. It then leaves the product question, whether 60 seconds is too slow and for whom, to the people who triage the finding.